**Design note: tools and structured output in a PHP service that uses Claude**

*Context.* The service calls Claude with tools and needs structured replies. It depends on the official Anthropic SDK for PHP, added with `composer require "anthropic-ai/sdk" "guzzlehttp/guzzle"`. It must be able to run against the standard Claude API and against Microsoft Foundry.

*What the SDK provides.* Two helpers are relevant. The tool runner, a beta feature reached through `$client->beta->messages->toolRunner()`, is the alternative to writing the tool loop by hand. `StructuredOutputModel` classes are the helpers for structured output. There is no Agent SDK for PHP, so that option is excluded from the design.

*The constraint.* The helpers are not present on every client. Through at least version 1.22.0, `Foundry\Client` has no `->beta` and does not accept `StructuredOutputModel` classes. The Amazon Bedrock client, `MantleClient`, has the same two gaps in those versions.

*Decision.* The Foundry path uses a manual tool loop and passes a raw schema for structured output. The path on the standard `Anthropic\Client` can use the beta tool runner and the `StructuredOutputModel` classes.

*Foundry setup.* Calling `new` on the Foundry client is not possible because its constructor is private. The service builds it this way:

```php
use Anthropic\Foundry;

$client = Foundry\Client::fromEnvironment(
    baseUrl: 'https://<resource>.services.ai.azure.com/anthropic/v1',
);
```

Deployment must set `ANTHROPIC_FOUNDRY_API_KEY`, the variable from which this client reads its key. The call needs a location too: `baseUrl` as shown above, or `resource` in its place.